Privacy mode in Claude's Personal Finance, a beta setting that hides balances but not chats, is switched on from a menu on the web and on desktop. The path is Personal Finance > 3 dots menu > Turn on privacy mode. These steps come from the Claude changelog entry of December 18, 2026, which gave a separate path for iPhone and Android.